Agent identity in Claude Managed Agents includes workload authorization grants (WAG), which are based on the Workload Authorization Grant draft specification, `draft-carleton-workload-authz-grant`. Under WAG, an agent accesses an MCP server under its own identity and not as you. You create, store and rotate no token or secret. The feature is in beta on the Claude API and open only by request; an organization asks for access at https://claude.com/form/workload-authorization-grants.